Every time Lucía asks Claude in Slack to fix something in the mobile app's repository, she pastes the same paragraph about naming conventions and how to run the tests. She would like those rules to travel with the code.

Claude Tag reads repository context files for this purpose. When Claude clones a repository it has been granted, that repository's `CLAUDE.md` and its `.claude/rules/*.md` files load, in the same format as in Claude Code. Lucía can commit her conventions like this:

```text
CLAUDE.md
.claude/rules/testing.md
```

The repository has to be granted to Claude, which an admin does on a bundle's page with **Add**, then **Repository**. One file doesn't get this treatment: a repository's `.mcp.json` is not loaded.